Fix every listed problem, then call activate again: that's the routine when an Amazon S3 bucket fails a check during External Storage activation through the Admin API (Enterprise Frontier Safeguards, beta). The list is `error.details.failed_checks`, whose objects each have `check`, `role`, and `message`. One check, `already_registered`, needs a separate remedy. Google Cloud Storage buckets report their problems in the same `failed_checks` field. For both clouds the response is a 400 with `error.details.error_code` set to `storage_verification_failed`.